`block_binding`, the preserved-thinking control under the `thinking-binding-controls-2026-08-01` beta header, goes with thinking type `adaptive` on Claude models that run the check (which validates replayed thinking blocks against earlier history). Other types fail: Claude Fable 5.2 returns a 400 for `enabled`, and the `"between_tools"` type on Claude Sonnet 5.5 rejects `block_binding`.

```json
"thinking": {"type": "adaptive", "block_binding": {"prefix_mismatch_behavior": "drop_block"}}
```